An operations engineer has Claude check dependency updates on her laptop on a recurring timetable, and she never chose a model for that job. Her company forces an organization default model over user selection and also sets `model` in managed settings. She wants to know which one the job will use.

The job is a local scheduled task in Claude Desktop with its model left on **Default**. With the organization default override on, such a task starts on the managed `model` value when it runs on schedule or from **Run now**. There are two exceptions: if the managed model isn't available to her, or if she runs a Claude Desktop version before v5.9827.0, the task starts on the organization default instead, provided she can select that. A run that starts as the app opens isn't covered by this rule.